**Jurisdiction and legal review for a Claude-drafted AI policy**

An AI policy drafted by Claude in Claude Academy's nonprofit use case addresses common considerations such as HIPAA for health information. Legal compliance, however, varies significantly by location. Users should ask Claude to research the regulations of their state or country, for example: "What AI-related regulations apply to nonprofits in [your state/region]?" Legal counsel should then review the policy to ensure it meets the jurisdiction's requirements before board adoption.